**Q: New to this. The Claude API says listing federation rules needs an `org:admin` token. Where does that token come from?**

There are two ways to obtain the OAuth access token with the `org:admin` scope that `GET /v1/organizations/federation_rules` requires. The first is to log in from the command line and ask for that scope:

```bash
ant auth login --scope org:admin
```

The second is to get the token from a workload identity federation (WIF) rule. Either route gives you a credential that the List Federation Rules endpoint accepts. An Admin API key is not a third option, since this endpoint refuses those keys.